So that a seller can read and change RoomieAI-written messages before named contacts are enrolled, Claude is told to offer drafts ahead of the run, 10 contacts per call, repeating until none of the named contacts is left out. A list of 25 people would therefore take three calls. Any edits the seller makes are applied. The offer is made when the enrollment's destination uses RoomieAI prompts. The tool for it is `commonroom_get_message_drafts`, and the instruction comes from the contact-actions skill of the partner-built Common Room plugin in Anthropic's knowledge-work-plugins repository.